Several researchers say Claude can no longer reach their Google Drive, and a developer reports the same about GitHub. The operations administrator shares the job with two other admins and can't tell who changed what.

Organization-level integration changes are listed in the Compliance API's activity feed, `GET /v1/compliance/activities`. Google Drive uses `claude_gdrive_integration_created`, `claude_gdrive_integration_deleted` and `claude_gdrive_integration_updated`. GitHub uses `claude_github_integration_created`, `claude_github_integration_deleted` and `claude_github_integration_updated`.

The suffixes mean the same thing for both services. `created` means the integration was enabled for the organization, `deleted` means it was disabled for the organization, and `updated` means its configuration changed. To see whether either was switched off, the administrator sends:

```http
GET /v1/compliance/activities?activity_types[]=claude_gdrive_integration_deleted&activity_types[]=claude_github_integration_deleted
```

If that finds nothing, the two `updated` types are the next place to look.